Three imports cover a first Java request to Claude Opus 5.6 on Claude Platform: a client class from `com.anthropic.client.okhttp`, and a request class and a model class from `com.anthropic.models.messages`. The request is assembled with a builder, sent with `client.messages().create(...)`, and its answer is read by calling `message.content()`. All three classes ship in the Anthropic Java SDK, version 3.27.0, available from Maven Central.

```kotlin
implementation("com.anthropic:anthropic-java:3.27.0")
```

```java
import com.anthropic.client.okhttp.AnthropicOkHttpClient;
import com.anthropic.models.messages.MessageCreateParams;
import com.anthropic.models.messages.Model;

static void main() {
    var client = AnthropicOkHttpClient.fromEnv();
    var params = MessageCreateParams.builder()
        .model(Model.CLAUDE_OPUS_5_6)
        .maxTokens(1024)
        .addUserMessage("List three uses for a paperclip.")
        .build();
    var message = client.messages().create(params);
    IO.println(message.content());
}
```